**Decision guide: null or a number in the pulse day record**

The pulse day record of the claude-for-manufacturing plugin (anthropics/claude-plugins-official) stores one site's figures for one production day. Several of its fields can be null, and the contract separates "unknown" from "zero." Use these cases to decide what to write or plot.

**Is the planning or production export missing?** `planned_qty` is null when the planning export is missing, and `actual_qty`, which holds good output, is null when the production export is missing. Otherwise each is an object mapping unit to number, such as `{each: 2030, box12: 520}`, and units are never summed together. If any match behind these totals rests on a normalization nobody has approved, the required `output_provisional` flag is true.

**Could an OEE component not be computed?** Write null for that component, and write null for the site-level `oee` as well. Null is not 0, and a missing component is never treated as 1.0. When computed, `oee` and `quality` fall between 0 and 1; `performance` is a number.

**Did `availability` come out above 1?** Keep the value. That can happen on unscheduled overtime, and the field is never clamped.

**Could a loss not be priced?** In the required `loss_usd` object, `{scrap, downtime, currency}`, `downtime` is null when unpriced and `scrap` is null when no standard cost was available. Each quantity left unpriced goes into `unpriced` with the reason. `rate_source` names where the rate came from (`env_variable`, `profile_confirmed`, `profile_placeholder` or `unset`) and never holds the rate value.

**Is `data_complete` false for the day?** Plot a gap in the trend, never a zero. Drawing a low day would turn "we could not see it" into "it was bad," the failure that the plugin's `absent-is-not-zero.md` exists to stop.